Cleanup of the NVIDIA OpenShell quickstart for Claude Managed Agents begins by stopping every running `start.sh` with Ctrl-C. Deleting the sandboxes afterwards does not clear everything. The agent and the environment remain and can be archived in the Console, the session remains, and the Docker image stays until you remove it:

```sh
docker rmi shs-openshell
```

The environment key should be revoked in the Console once it is no longer needed.